A support-ticket triage service requests identity tokens from SPIRE for several destinations, including a search cluster and a billing system. In testing, a token meant for the search cluster was accepted for Claude API access.

The cause is a Workload Identity Federation rule with no `audience` matcher. Such a rule accepts JWT-SVIDs (SPIFFE's signed identity tokens) issued for any audience, even those the workload requested for unrelated relying parties. The fix has two halves. First, always set `audience` in the rule's `match` block:

```json
{
  "subject_prefix": "spiffe://prod.example.com/ns/support/sa/triage",
  "audience": "https://api.anthropic.com"
}
```

Second, request that same value when fetching the token, either in the spiffe-helper configuration or in the Workload API call. In Python with py-spiffe, the call is:

```python
from spiffe import JwtSource

jwt_source = JwtSource()
svid = jwt_source.fetch_svid(audience={"https://api.anthropic.com"})
```

Anthropic then rejects SVIDs issued for other relying parties.